The Marketing Material Self-Review Tool, which Anthropic's marketers use to have Claude check their drafts, also feeds into the formal legal review that follows. When content does get submitted for that review, it is triaged to the right lawyer on Anthropic's legal team. The issues that the tool already flagged during the self-check are attached to the submission.